A product owner named Henrik has just heard of a bug in a corner of his inventory app that, it turns out, nobody ever wrote a check for. He wants to know where else the same thing could be true. His team's cases are in a Qase project.

The `analyzing-test-coverage` component of the Quality Supervisor plugin, listed in the Claude marketplace, finds where a Qase project's test coverage is thin. Coverage here means how much of the product the tests actually check, and a coverage gap is an area they miss. The listing says to use the component when the user asks about test coverage or coverage gaps, what isn't tested, untested areas, or what is missing tests. With the plugin added, Henrik can ask Claude in those same words: "What isn't tested in our Qase project?"